**Actions you skip still need an answer**

When the second of four desktop actions in a turn fails, your application does not run the third and fourth. It answers each of them anyway, flagging the result as an error and stating that the action was never executed. In Python, with `block` as a skipped `tool_use` block:

```python
result = {
    "type": "tool_result",
    "tool_use_id": block.id,
    "toolset_name": "computer",
    "content": "Not executed: an earlier computer action in this turn failed.",
    "is_error": True,
}
```

That `content` string is the halt text for batch actions in the Claude API's computer use toolset, `computer_toolset_20260801`.